The LinkedIn Hiring Pro connector, which lets eligible LinkedIn members post one free job from Claude, handles three supporting tasks. It can resolve ambiguous company and location matches. It can complete work-email verification when that verification is required. It can also show whether the job is live or under review.